In the tax-season-organizer skill from Anthropic's Small Business plugin, the quarterly estimated tax summary begins with a header. That header is an H2 (second-level heading) reading "Estimated tax summary", together with the quarter and the tax year. Beneath it sits a subline with three items: the prepared date, the year the rate tables came from, and the words "For review by your accountant."